**Code review: adding a $25 cap to a Claude Managed Agents job (Python SDK)**

The submitted change, where `analyst`, `env` and `first_events` are an existing agent, environment and list of initial events, and `BETAS` is `["managed-agents-2026-04-01"]`:

```python
session = client.beta.sessions.create(
    agent=analyst.id,
    environment_id=env.id,
    initial_events=first_events,
    betas=BETAS,
)
client.beta.sessions.update(
    session.id,
    budget={"type": "limit", "max_list_cost": {"currency": "USD", "amount": "25.00"}},
    betas=BETAS,
)
```

**Comment 1: the budget arrives too late.** This session is created without `budget`, which makes it uncapped, and a session that starts without a budget can never acquire one. Move the field into `sessions.create`.

**Comment 2: the amount uses the wrong encoding.** `amount` is an integer string counted in minor units, so $25.00 is written `"2500"`. Writing `"25"` would mean twenty-five cents. The value stays a string and fractional cents are rejected, which is why no float rounding ever touches it. `"USD"` is correct and is the only currency accepted.

**Comment 3: add a formatter for logging.** Every cost amount the API returns, `usage.list_cost` included, comes back in the same minor-unit string form. One helper covers them all.

Suggested revision:

```python
from decimal import Decimal

def usd(money) -> str:
    return f"${Decimal(money.amount) / 100:.2f}"

session = client.beta.sessions.create(
    agent=analyst.id,
    environment_id=env.id,
    budget={"type": "limit", "max_list_cost": {"currency": "USD", "amount": "2500"}},
    initial_events=first_events,
    betas=BETAS,
)
print("budget:", usd(session.budget.max_list_cost))
```

The print statement reads the configured cap from `session.budget.max_list_cost` and shows `budget: $25.00`, confirming that the cap was attached. This code needs `anthropic>=0.121.0`.